**Q: Since `null` clears a field in `agent_with_overrides`, can I null out `model` on a Claude Managed Agents session too?**

No. `model` is the one field in `agent_with_overrides` (the per-session override form of the `agent` parameter) that is never clearable. Sending `model: null`, which is `None` in Python, fails with a 400 error, `agent_model_required`.

You have two valid choices. Leave `model` out and the session inherits it from the referenced agent version, or supply a value and it replaces the agent's model for that session. This Python call clears the system prompt, which is allowed, and inherits the model:

```python
session = client.beta.sessions.create(
    agent={"type": "agent_with_overrides", "id": agent.id, "system": None},
    environment_id=environment_id,
)
```